**Q: Would it be smart to replace my agent's system prompt with something like "You are a summarizer" just for the compaction call?**

No. An on-demand compaction request (Claude API beta, header `compact-2026-09-04`, parameter `compaction: {"type": "summarize"}`) should carry the system prompt and the tools that the rest of the conversation uses. The API already has its own summarization prompt, which it applies when you give no `instructions`.

The cost of a mismatch shows up on models with preserved thinking: if the system prompt or tools differ, the thinking in any turns you keep becomes invalid. Sending the tool definitions is safe, since the summarization call reads them and never runs a tool. If the conversation has no system prompt and no tools, the compaction request has none either.